An on-call site reliability engineer has been handed a Compliance API key and an organization UUID. Before writing any code, she wants one terminal command that fetches the organization's roles, and she is unsure where the key goes.

A single curl call to the List Compliance Roles endpoint of the Claude Compliance API does it. The key travels as a Bearer token, meaning it follows the word `Bearer` in the `Authorization` header:

```bash
curl https://api.anthropic.com/v1/compliance/organizations/$ORG_UUID/roles \
    -H 'anthropic-version: 2026-10-21' \
    -H "Authorization: Bearer $ANTHROPIC_COMPLIANCE_API_KEY"
```

She sets `ORG_UUID` to the organization UUID and `ANTHROPIC_COMPLIANCE_API_KEY` to the key. The double quotes around the `Authorization` header let the shell fill in the variable. The command also sends `anthropic-version: 2026-10-21`. With no `limit` parameter, it returns at most 500 roles in the `data` array.